**`ProcessError` (Claude Agent SDK, Python)**

`ProcessError` is the exception that the Python Claude Agent SDK raises when the Claude Code process exits with a nonzero code. Its message states the code twice, as in `Command failed with exit code 1 (exit code: 1)`, and the `exit_code` attribute holds the value. A bare `ProcessError`, meaning one that is not the `ResultError` subclass, tells you the CLI exited without reporting an error result.

```python
try:
    await run_agent()  # your code that uses the SDK
except ProcessError as error:
    print(error.exit_code)
```